**Q: I'm pretty new to this. My widget shows cards for options that Claude chose, and I'd love users to see why each one was picked, right there on the card. Is there a known pattern for that?**

There is. The `build-mcp-app` skill in Anthropic's `mcp-server-dev` plugin, which covers adding inline chat widgets to MCP servers, calls it putting Claude's reasoning in the payload. Give each item a short `note` field that holds why Claude picked it, and have the widget render that note as a callout on the item's card. Users then get the reasoning inline with the choice. One step is needed on the server side: the skill says to mention the `note` field in the tool description so that Claude populates it.